Wei's mail-triage agent sometimes crashes halfway through registering a callback with an MCP server. To avoid duplicates on retry, he generates a unique identifier for each registration and saves it to disk.

With webhook subscriptions in the MCP Events Extension (SEP-3415, created 2026-10-05, status Final), he can delete that code. A subscription's identity is this tuple:

```
(principal, delivery.url, name, arguments)
```

It combines the authenticated principal, the callback URL, the event type's name and the subscription arguments. Since that is everything that semantically defines a subscription, `events/subscribe` is naturally idempotent: repeating it with the same values refers to the same subscription. The client has no identifier to generate or persist.

The server does derive a subscription `id`, but it is only a routing handle. It is not a capability.